**Reference card: the four web tool settings in Claude Managed Agents**

The toolset `agent_toolset_20260401` takes per-tool settings in its `configs` array. Four of them concern the web tools.

| Setting | `web_search` | `web_fetch` | Where in the Console |
|---|---|---|---|
| `allowed_domains` | yes | yes | agent form |
| `blocked_domains` | yes | yes | agent form |
| `max_content_tokens` | no | yes | Raw view |
| `user_location` | yes | no | Raw view |

**Domain lists belong to one tool.** `web_search` and `web_fetch` do not share a list, so a filter on one leaves the other unaffected. The two may even use opposite styles within a single toolset: search can be confined with `"allowed_domains": ["docs.example.com", "arxiv.org"]` while fetch avoids a host with `"blocked_domains": ["ads.example.com"]`.

**`max_content_tokens`** limits how much fetched text enters the context. The value is a positive integer, such as `50000`. The limit covers text only, and binary content, PDFs for example, is not capped.

**`user_location`** is an object whose `type` is `"approximate"`. Four further fields are optional individually, yet at least one must be present:

- `city`
- `region`
- `country`, a 2-letter uppercase ISO 3166-1 code
- `timezone`, an IANA name

A valid value:

```json
{ "type": "approximate", "country": "US", "timezone": "America/Los_Angeles" }
```

An object holding `type` alone does not meet the rule, and neither does a lowercase `"us"`.

**Console users** will find allow-list and block-list controls for the web tools on the agent form. To set `user_location` or `max_content_tokens`, open the agent's Raw view.